An IT support manager hears that engineering wants a new coding assistant on every developer's machine, and he asks who would do the installing and how long it might take. Anthropic's case study of Satispay, the Italian payment network, describes a rollout handled by a team like his. Satispay's Claude Code rollout took 30 days from decision to full coverage, and IT support handled it. The tool shipped to every engineering laptop through Satispay's managed device fleet, the company machines that are centrally administered. As a result, Claude Code was available on an engineer's first day with nothing to configure. The case study reports that adoption across Satispay's engineering organization was over 90%.